**Q: Am I right that the Zoom plugin's upload examples drop the meeting title into the filename exactly as typed?**

Not quite. The S3 and GCS examples in the Recording Download Pipeline use case of the Zoom plugin (anthropics/knowledge-work-plugins) sanitize the meeting topic first. Every character that is not an ASCII letter or digit becomes an underscore, and the result is cut to its first 50 characters. The cleaned value, `safeTopic`, then goes into a path under `recordings/`, grouped by meeting UUID and finished with the file's type and extension:

```javascript
const safeTopic = topic.replace(/[^a-zA-Z0-9]/g, '_').substring(0, 50);
const key = `recordings/${meetingUuid}/${safeTopic}_${file.file_type}.${file.file_extension}`;
```

The GCS example builds the same pattern but names the variable `filePath`.